Does tracing Claude requests in an observability platform require a version 5 model? It doesn't. Six version 4 models qualify: `claude-opus-4-5-20251101`, `claude-opus-4-6`, `claude-opus-4-7`, `claude-opus-4-8`, `claude-sonnet-4-6`, and `claude-haiku-4-5-20251001`. So does `claude-mythos-preview`. Thirteen version 5 models qualify too: `claude-opus-5`, `claude-opus-5-5`, `claude-opus-5-6`, `claude-sonnet-5`, `claude-sonnet-5-5`, `claude-sonnet-5-6`, `claude-haiku-5-5`, `claude-fable-5`, `claude-fable-5-1`, `claude-fable-5-2`, `claude-mythos-5`, `claude-mythos-5-1`, and `claude-mythos-5-2`. Together these are the models that the Claude API's OpenTelemetry export supports.